# Worked example: moving a long Claude request to streaming

A reporting job sends long-running requests to the Claude Messages API without streaming. Its log shows three failures.

| Request | Status | Error type |
| --- | --- | --- |
| A | 504 | `timeout_error` |
| B | 500 | `timeout_error` |
| C | 500 | `api_error` |

**Request A** timed out during processing, which is the standard meaning of a 504.

**Request B** has a different status and the same type. The API returns `timeout_error` with a 500 when, for example, a request hits the server's time limit before any response has started. B belongs with A, and both call for the streaming Messages API, the recommended choice for long-running Messages requests.

**Request C** is a separate matter. An `api_error` is an unexpected failure internal to Anthropic's systems. The developer looks at the `x-should-retry` response header and does not resend if it reads `false`. Should the error keep recurring, the developer contacts support and supplies the request ID.

**After the change.** The job now receives server-sent events (SSE), and its failure handling must grow. A stream opens with status 200, yet an error can still occur later. Such an error bypasses the usual HTTP status handling and shows up as an error event mid-stream. The SDK does not retry it, so the job's own code catches it and decides what to do.

**The handler's final layout.** For errors returned as HTTP statuses, 500 and above map to `api_error` (500), `timeout_error` (504) and `overloaded_error` (529). The 4XX pairs are 400 `invalid_request_error`, 401 `authentication_error`, 402 `billing_error`, 403 `permission_error`, 404 `not_found_error`, 409 `conflict_error`, 413 `request_too_large` and 429 `rate_limit_error`.